The algorithmic-art skill in Anthropic's anthropics/skills repository tells Claude to preserve the look and layout of its viewer template, `templates/viewer.html`. The Anthropic branding to keep consists of Poppins/Lora fonts, light colors and a gradient backdrop. The sidebar keeps its order of Seed, Parameters, optional Colors and Actions. The skill also lists what to avoid: creating HTML from scratch, inventing custom styling or color schemes, using system fonts or dark themes, and changing the sidebar structure.